A game studio's QA lead, Noor, wants testers to summon Claude by naming it in a bug report, a comment or a line-by-line review note, and wants it to stay idle otherwise.

The Claude Code GitHub Actions example workflows for Amazon Bedrock, Google Cloud's Agent Platform and Microsoft Foundry do this. They listen for new issue comments, new pull request review comments and newly opened issues. A job-level `if` then looks for `@claude` in the comment body, or in the issue's body or title:

```yaml
on:
  issue_comment:
    types: [created]
  pull_request_review_comment:
    types: [created]
  issues:
    types: [opened]

jobs:
  claude-pr:
    if: |
      (github.event_name == 'issue_comment' && contains(github.event.comment.body, '@claude')) ||
      (github.event_name == 'pull_request_review_comment' && contains(github.event.comment.body, '@claude')) ||
      (github.event_name == 'issues' && (contains(github.event.issue.body, '@claude') || contains(github.event.issue.title, '@claude')))
```

Noor notes one hazard for the studio's public repositories: there, a comment containing the trigger phrase from any user starts the workflow.